**`INSPECTOR_TLS_KEY_PATH` and `INSPECTOR_TLS_CERT_PATH`**

`INSPECTOR_TLS_KEY_PATH` and `INSPECTOR_TLS_CERT_PATH` make the MCP Inspector, the tool for testing Model Context Protocol servers, serve its own web UI over `https`. They are the option for a setup without a reverse proxy. When the two variables are set in the Inspector's Docker image, the image's `HEALTHCHECK` also probes the UI over `https`.